**Joining MCP's final technical decision-makers**

Lead Maintainers of the Model Context Protocol (MCP) project figure in both routes to its technical leadership: they appoint a person directly, or they approve someone nominated by a majority of the sitting group. That group should weigh how well its makeup reflects the whole ecosystem, enterprise adopters running MCP in production included. A suitable person has spent 6 months or more contributing steadily as a Maintainer or in a similar role, has judged complex project-wide questions well, is trusted and respected across organizations, and is deeply committed to MCP's long-term success. SEP-2148, the Final MCP Contributor Ladder dated 2026-01-15, sets this path to Core Maintainer.